**One person doing all the people work**

At a furniture workshop with forty staff, the office manager handles hiring, welcomes new starters, chases appraisal forms and answers questions about company rules. He uses Claude Cowork and explains each kind of task from scratch every time.

The Human Resources plugin for Claude Cowork is aimed at this spread of work. It covers people operations: recruiting, onboarding, performance reviews, compensation analysis and policy guidance. He installs it by choosing Add on the plugin. It ships with skills that serve as starting points, among them `/recruiting-pipeline`, which tracks and manages recruiting pipeline stages, and he can customize a skill with his own practices through conversation. If an admin manages plugins for his organization, the plugin may not be available to him yet.